In-meeting chat messages need only one setting in the Zoom plugin's example Zoom RTMS configuration: the content type, given as 5 for TEXT. Transcripts are configured with the same value, so both text-based media types share it. In this partner-built plugin, kept in Anthropic's knowledge-work-plugins repository, the setting is the whole of the `chat` block within the `mediaParams` object, shown here after the `transcript` block:

```javascript
transcript: {
  content_type: 5,  // TEXT
  src_language: 9,  // English
  enable_lid: false
},
chat: {
  content_type: 5   // TEXT
}
```